# Design note: planned shutdowns for a fleet of Claude Code self-hosted runners

**Scope.** This note covers runners that serve Claude Code cloud sessions in a self-hosted environment, a public beta feature on Team and Enterprise plans. Two terms recur. The drain is a runner's graceful shutdown, and the stop timeout is the time the supervisor allows after `SIGTERM` before killing the runner.

**Rolling restarts.** We fix `--drain-wait-sec` before anything else, at roughly the length of the turns and background tasks that should complete, and the runner stops waiting as soon as they finish. The stop timeout follows as that wait plus at least 80 seconds at default settings. A 120-second wait turns the usual `90` into `200`, in `terminationGracePeriodSeconds` on Kubernetes or `stop_grace_period` on Docker Compose.

**Hosts with a planned stop time.** Runners that use `--retire-at` get a retire time computed at each launch, such as `date +%s` plus the intended lifetime. Between that time and the host's stop we reserve room for three things: typical turns finishing, the wait for background tasks, and the shutdown time the runner logs at startup.

**Deferred drains.** `--defer-shutdown-max-min <n>` (Claude Code v2.1.238 or later) lets a runner go on serving the sessions it holds for up to `n` minutes after the first signal. Its stop timeout has to include the time before the drain starts, so we take the larger number printed after the `This runner needs up to` line.

**Communication.** Ahead of any restart that will interrupt sessions, an Owner posts a status message on the environment from the Cloud environments admin page, claude.ai/admin-settings/cloud-environments. It appears to members at claude.ai/code in sessions in that environment. The post carries an expiry, or the Owner takes it down when the runners return.